**Keeping 429s out of the tail**

An application running close to its Claude API rate limits can find that its worst wait times are made of retried 429 responses. The prevention is to keep rate-limit headroom. A second check belongs with it when the goal is bounding the slowest tasks: open the SDK client's configuration and confirm that its timeout and its retry behavior are consistent with the latency target the product has set.